**Quick check: for hydrophobic patches, Binder Gauntlet measures surface area with the target removed from the model?**

Yes. The developability reference of Anthropic's Binder Gauntlet skill computes per-atom solvent-accessible surface area (SASA) with freesasa on the binder alone, taken from the complex model with the target deleted. A hydrophobic patch is then defined as a connected set of exposed side-chain atoms within about 5 Å, drawn from A, V, I, L, M, F, W, Y and P, plus C if the binder has any. Two values are reported for the design: the area of the largest patch and the total exposed hydrophobic area.